**Kubernetes: disabling idle cleanup before a self-hosted Managed Agents rollback**

*Which value? Which files?*

The setting is `dispatcher.retentionDays`, and it lives in the sandbox values files. Idle cleanup in self-hosted Claude Managed Agents removes an idle session's `/workspace` files after a set time, and it has to be off for a rollback. Work in this order:

1. Look through the new release's sandbox values files and write down any `dispatcher.retentionDays` value that you find. Those notes are what you use to put the limit back later.
2. Set `dispatcher.retentionDays` to `0` in each file that sets it, covering the old release's files as well as the new release's.

Editing both sets keeps cleanup disabled whichever release you start.